**Three request fields shared by Python and TypeScript on Bedrock**

Text generation with Claude on Amazon Bedrock takes `model`, `max_tokens` and `messages` in Anthropic's Python and TypeScript SDKs alike. What differs is the import and the spelling of the region option: `awsRegion` below, `aws_region` in Python, where the import is `from anthropic import AnthropicBedrock`.

```typescript
import AnthropicBedrock from "@anthropic-ai/bedrock-sdk";

const client = new AnthropicBedrock({ awsRegion: "us-west-2" });

const message = await client.messages.create({
  model: "global.anthropic.claude-opus-4-6-v1",
  max_tokens: 256,
  messages: [{ role: "user", content: "Hello, world" }]
});
console.log(message);
```

For models numbered 4.6 or lower, such as Claude Opus 4.6, use `npm install @anthropic-ai/bedrock-sdk@0`. The latest SDK sends API version `2026-10-21`, which can produce a 400 error from them on Bedrock.